**Q: I support a busy executive and draft a lot of her email. Has anyone used Claude to match a leader's writing voice?**

One customer quoted in Anthropic's Claude for Microsoft 365 announcement described this use. In that customer's words: “We can instruct Claude to build a style guide from an executive's prior written communications so our EAs can draft their emails in their voice.” EAs are executive assistants. The approach has two steps: Claude builds a style guide from what the executive has previously written, and the assistants then draft emails in that executive's voice. The customer called it “high-leverage work the team would never have time to set up by hand.”